Suppose a product tells Claude in its system prompt to stay on one task, while end customers remain free to send anything and see everything that comes back. That prompt is useful, yet it falls short as the only control. What's missing is a limit enforced by the product: a restriction on customer input, on the output customers see, or on both together. Limits of this product-enforced kind are what a Claude offering needs in order to be classified as non-promptable.